Server-side fallback and a retry with a resumption token share one set of `fallback` block rules in Resumable Messages (Claude API beta). The retry counts when `messages` ends in all the complete blocks of the refused turn, so that the other model takes it over. In either case, complete blocks are returned as received, later requests keep the `resumption-2026-10-08` header, and tool calls that the API skips aren't run. Text that the new model restarted has its earlier copy removed from the display only.